**Product won't accept any change in answer quality. Is there anything left to cut on our Claude API bill?**

Five levers remain, and none of them lowers output quality:

- prompt caching
- input-token hygiene, which includes a prompt audit of your prompts, skills and tool descriptions
- loop hygiene
- output-token hygiene
- batch processing

These are called "free wins" because they reduce what you pay while leaving the quality of the results alone. They come first in any cost effort, ahead of tradeoffs such as effort or model choice, which do exchange intelligence for savings. "Free" refers to quality, not to speed: batch processing adds latency, so check whether product cares about response time before moving interactive traffic onto it.